# How to Write a Compact CLAUDE.md Update

The claude-md-improver skill in Anthropic's CLAUDE.md Management plugin has update guidelines for editing CLAUDE.md, a project's memory file for Claude. These steps follow them.

**1. Test the content against the core principle.** Add a fact only if it will genuinely help future Claude sessions. The guidelines call the context window precious and say that "every line must earn its place."

**2. Choose facts tied to the project.** Configuration quirks qualify because they are knowledge specific to the environment. The guidelines' examples are that `NEXT_PUBLIC_*` variables have to be set at build time rather than at runtime, and that a Redis connection needs a `?family=0` suffix for IPv6.

**3. Cut the explanation down.** Background that teaches a general concept should go. In place of several sentences on what JSON Web Tokens (JWT) are, the guidelines prefer "Auth: JWT with HS256, tokens in `Authorization: Bearer <token>` header."

**4. Present the change in three parts.** First name the file and section, for example `File: ./CLAUDE.md` with a new section placed after an existing heading. Next show a diff in which added lines begin with `+`. The two configuration quirks above could be shown like this:

```diff
+## Config
+
+- `NEXT_PUBLIC_*` vars must be set at build time, not runtime
+- Redis connection requires `?family=0` suffix for IPv6
```

Finish with a note that opens with "Why this helps:" and gives the reason for the addition.